Invoices for Claude usage on Claude Models on Google Cloud (Google managed) arrive from Google Cloud. The amount depends in part on which of three endpoint types carries your requests: global (region value `"global"`), multi-region (`"us"` or `"eu"`), or regional (a single region such as `"us-east5"`). To look up the actual prices, consult Google Cloud's Generative AI pricing page.